**We use Okta, and I don't see it among the tiles in the Claude Console's Connect workload wizard. Does that mean Workload Identity Federation doesn't support it?**

Okta works; choose **Custom OIDC**. That option is for any standards-compliant provider without its own tile, and SPIFFE falls in the same group.

The wizard, which sets up Workload Identity Federation for the Claude API, has dedicated tiles for five providers: GitHub Actions, AWS, Google Cloud, Microsoft Entra ID and Kubernetes. Picking one of those fills in the issuer URL pattern for you, along with the match fields that the provider's JWTs support. Match fields are the conditions an incoming JWT must meet under a federation rule. The tiles save typing, but they are not the full list of usable identity providers.